**Too many subtasks in one Workflow call. What happens to the extras?**

They don't run, and the model is told so. Anthropic's Python orchestration mode example for the Claude API slices the list before fanning out to parallel subagents:

```python
subtasks = all_subtasks[:MAX_TOTAL_SUBTASKS]
dropped = len(all_subtasks) - len(subtasks)
```

When `dropped` is above zero, the tool result begins with a note that gives the number of subtasks left out and says to rerun them in a follow-up Workflow call.

Two separate limits are involved. `MAX_TOTAL_SUBTASKS` bounds how many subtasks the model can queue in a single call to the Workflow tool. `MAX_CONCURRENT`, set to 10 in the example, bounds how many subagents run at the same moment; the sequential PHP port ignores it. Keeping the limits apart lets the model plan a large backlog without launching all of it at once.